**Opening one more method for a ticketing system**

The IT team at a regional hospital supply distributor lets Claude read its ticketing API from a Slack channel. Now Claude must also create tickets. The team's script fetches the whole rule and resends every setting, for fear that anything omitted will be wiped.

That caution is unnecessary in the Claude Tag API (beta, Claude Enterprise organizations only). The rule is a domain entry, which allows or blocks requests for a Bundle. An update accepts `match` (which requests the entry selects), `action` (allow or block), or both. Omitted fields keep their stored values, even inside `match`. A list that is sent replaces the stored one, so the existing methods go in too.

```python
import anthropic

client = anthropic.Anthropic()
client.beta.organization.claude_tag.bundles.domains.update(
    "apr_01Tk7mWb4XcQ9dF2yLs8Vn3e",
    bundle_id="capp_011CZkZjLP1cWxj5EtMmdgbq",
    match={"methods": ["GET", "HEAD", "OPTIONS", "POST"]},
)
```

This Python SDK call leaves the ports, path patterns and action untouched.